A board game café owner put a tournament scoreboard, an artifact that saves scores, on her Claude profile (in beta on Ultra plans). Players who open it complain that they can't enter their results, and its multiplayer feature does nothing for them.

Visitors to an artifact on a profile can't add, change, or delete its saved data. Live features, such as shared cursors or multiplayer, don't work for visitors either, and she can't see who's visiting.

To let her two staff members record scores, she can invite them as Editors, who are able to add, change, and delete the data. Two cautions apply. What Editors add can show on her profile, and Editors can invite other Editors, so the group able to change the scoreboard may grow beyond the people she picked.